To read or set the workspace calendar free/busy event for a user, the Zoom Rooms API offers GET and POST on `/workspaces/users/{userId}/calendar/settings`. Workspace photos are added with POST and deleted with DELETE on `/workspaces/settings/photos`. Changes to workspace settings go through `PATCH /workspaces/settings`, whose operation ID is `updateWorkspaceSettings`. The Workspaces tag of `rooms.md`, the endpoint inventory in the partner-built Zoom plugin of anthropics/knowledge-work-plugins, contains all of these calls.